`webinar:write:sip_dialing` and `webinar:write:admin:sip_dialing` are a pair of Zoom classic OAuth scopes that share one description, "Get CRC dial string with passcode". Each is associated with a single API, Get a webinar SIP URI with passcode. The pair appears in the Webinar group of the classic scopes reference, a file in the oauth skill of the partner-built Zoom plugin in Anthropic's knowledge-work-plugins repository.